**Do I have to host a sandbox for the scripts in programmatic tool calling?**

*I pictured Claude sending me code that I'd run on my own machines.*

No. Programmatic tool calling is one of the Claude API's server-side tools, and the script executes in the code execution container. Claude composes several tool calls into that one script. Whenever the script invokes a tool, the container pauses, the call executes, and the result comes back to the running code rather than to Claude's context.

From there the script handles the result with normal control flow, as any program would. It might branch on a value or loop on to the next invocation, where the container pauses again. When the script finishes, only its final output returns to Claude.